`stderr`, the standard error stream of a server running over the Model Context Protocol (MCP) stdio transport, is available for logging. Under specification version 2026-07-28, the server MAY write UTF-8 strings there for any logging purpose, whether informational, debug, or error messages. The client that launched the server MAY capture that output, forward it, or ignore it, and SHOULD NOT assume that text appearing on `stderr` signals an error condition.